Adding sample inputs to a `get_weather` tool changes only the tool's entry in `tools`. The Claude API request stays outside the beta namespace and sends no beta header, unlike a request to the MCP connector, the beta for remote MCP server tools. When `location` is required and `unit` is optional, one sample can fill both and another can omit the unit:

```json
[{"location": "San Francisco, CA", "unit": "fahrenheit"}, {"location": "New York, NY"}]
```

That array becomes the value of a plain field named `input_examples`.